**App Router and Pages Router compared: Zoom Video SDK examples for Next.js**

The "Framework Integrations" reference in the Zoom plugin for Claude shows Zoom Video SDK code for both Next.js routing systems. In each version a server endpoint returns a session signature, which is a signed JWT, but the file names and handler shapes differ.

| | App Router | Pages Router |
|---|---|---|
| Official code | zoom/videosdk-nextjs-quickstart | the `pages-router` branch of that repository |
| Signature file | `app/api/signature/route.ts` | `pages/api/signature.ts` |
| Handler | exported async `POST(request: NextRequest)` | default-exported `handler` using `NextApiRequest` and `NextApiResponse` |
| Reading `topic` and `role` | `await request.json()` | `req.body` |
| Success response | `NextResponse.json({ signature })` | `res.status(200).json({ signature })` |
| Video page | `app/video/page.tsx` | `pages/video.tsx` |

The two endpoints treat the HTTP method differently. The App Router file names its exported function `POST`. The Pages Router handler inspects `req.method` itself, and any request that is not a POST gets status 405 with the error "Method not allowed".

The video pages also take different routes around server-side rendering (SSR). The App Router page opens with the `'use client'` directive. The Pages Router page instead brings in its video component through `next/dynamic` with SSR turned off:

```tsx
// pages/video.tsx
import dynamic from 'next/dynamic';

const VideoComponent = dynamic(() => import('../components/Video'), {
  ssr: false,
});

export default function VideoPage() {
  return <VideoComponent />;
}
```